Late on a Friday, the developer of a birdsong-identification app needs a fresh secret token for a test server and a separate project space to try it in. He signs in to the Claude Console for Claude Platform on AWS and finds no place to issue the token.

The Claude Console has no **API keys** page for Claude Platform on AWS. Keys are managed on the AWS side: in the AWS Console, go to **Claude Platform on AWS → API keys**.

He can handle the second errand in the AWS Console as well. It has a **Workspaces** page for creating additional workspaces, renaming a workspace, or archiving one. Workspace management, unlike key management, also exists in the Claude Console, where the Admin role can create, rename, and archive workspaces on that Console's own **Workspaces** page.